**`client.files.download` and `write_to_file` in the Python SDK**

`client.files.download` is the Claude Python SDK call that retrieves a file through the Files API, including a document generated by an Agent Skill. It takes `file_id`, and the object it returns has a `write_to_file` method that saves the content to a path. Set `file_id = None` before extracting the ID from the Messages API response, then wrap the download in `if file_id:` so that it runs only when an ID was found.

```python
if file_id:
    output_path = Path(tempfile.gettempdir()) / "renewable_energy.pptx"
    file_content = client.files.download(file_id=file_id)
    file_content.write_to_file(output_path)
```